**Encrypted payloads and retention eligibility are separate questions**

Cloudflare cannot read the request or response payloads that pass through a tunnel to a private Model Context Protocol server, although it receives connection metadata such as timing and byte volume. That encryption is distinct from retention status. MCP tunnels on Claude Platform, being offered as a research preview, are not eligible for zero data retention (ZDR). Readers who want the data-flow boundary and the subprocessor details can find them on the MCP tunnels on Claude Platform page, under its Security model heading.